Two pieces of information identify a membership in the Claude API: which Workspace is meant and which User is meant. The beta Get Workspace Member endpoint receives both as strings inside the request path, `/v1/organizations/workspaces/{workspace_id}/members/{user_id}`. The Workspace's ID fills the segment after `workspaces/`, a parameter named `workspace_id`, while the User's ID fills the segment after `members/`, a parameter named `user_id`.